An "Added by" column in a railway operator's plugin catalog is blank for every plugin that came from the team's repository, and the developer suspects a permissions problem.

Nothing is being withheld. In the Claude Enterprise Plugins API, `created_by` is `null` when no creator is recorded, such as for plugins synchronized from Git. When a creator is recorded, it takes one of these shapes:

```json
{"type": "user_actor", "user_id": "user_...", "email_address": "..."}
{"type": "api_actor", "api_key_id": "apikey_..."}
```

A `user_actor` is a person working in claude.ai, and `email_address` might be `null`, so the column can fall back to `user_id`. An `api_actor` is an API key. Other actor types might appear, so the catalog code needs a default branch that prints the `type` instead of failing. For `null`, "not recorded" is an accurate label.